An instructional coach reviews end-of-class questions from a science department and finds most of them ask students to recall a definition. He wants a rule for what a single closing question should demand. The science guidance in the `k12-lesson-plan-creation` skill, from Anthropic's anthropics/k12-teacher-skills repository, gives one. The exit ticket, the final phase of the lesson, is one item, and it requires students to apply that day's Disciplinary Core Idea (DCI), the specific content idea of the lesson. Students must do so using a Science and Engineering Practice (SEP) and the lesson's Crosscutting Concept (CCC). These are the three dimensions in which the skill states a science lesson's learning targets, so a single item draws on all three: the day's DCI, applied through a SEP and the lesson's CCC.